A C# developer checking what could break in an upgrade has two items to review for the release dated 2026-10-21. One concerns dependencies, since the `Anthropic` package had to be at 13.0.0 or later from that release. The other concerns the API, as support was added for the new API version 2026-10-21. Together these made up the full list of breaking changes in version 1.0.0 of Anthropic.Mcp, a package of the Anthropic C# SDK.